**What comes back when a deployment is archived**

The sample response for archiving a deployment in the Claude Managed Agents beta holds eighteen top-level fields. It identifies the deployment with `id`, `name`, `description` and `type` (set to `"deployment"`). Its setup appears in `agent`, `environment_id`, `vault_ids`, `initial_events`, `schedule`, `resources`, `async_tools`, `budget` and `metadata`. State and time are given by `status`, `paused_reason`, `archived_at`, `created_at` and `updated_at`. Together they form the `BetaManagedAgentsDeployment` object that the Claude API's Archive Deployment endpoint returns.